Token counting is a Claude Platform feature that determines how many tokens a message contains before the message is sent to Claude. It gives a developer a number to plan with ahead of the actual request. The feature has three main uses: managing rate limits and costs proactively, making model routing decisions, and optimizing a prompt so that it fits a specific length. Token counting is a stable feature, exposed through the `messages/count_tokens` method of the Claude API.